**YUV420 (I420) in the Zoom Windows Meeting SDK**

YUV420, also called I420, is the format in which the Zoom Windows Meeting SDK delivers raw video frames. It splits an image into three separate planes. The Y plane holds luma, meaning brightness, at full resolution. The U plane holds Cb, the blue-difference color information, at quarter resolution, and the V plane holds Cr, the red-difference color information, also at quarter resolution. The raw video capture guide in the partner-built Zoom plugin, kept in Anthropic's `knowledge-work-plugins` repository, describes the format this way.